The claude-md-improver skill, which audits CLAUDE.md files as part of the CLAUDE.md Management plugin, describes each criterion in its rubric with a short ladder of score levels. Commands/Workflows and Architecture Clarity are the 20-point criteria, and each can land at 20, 15, 10, 5 or 0. The remaining four criteria (Non-Obvious Patterns, Conciseness, Currency and Actionability) top out at 15 and are scored at 15, 10, 5 or 0.